**Decision guide: choosing an Anthropic webinar for a nonprofit team**

Anthropic offers several on-demand webinars about using Claude at nonprofit organizations. Three of them answer distinct needs, so the choice depends on the viewer's role and question.

*If you manage your organization's Claude settings:* watch "Claude for Nonprofits: An Admin's Guide to Data Handling and AI Policy." Anthropic addresses it to the admin responsible for those settings. It offers written answers on data handling, along with an AI use policy that fits on one page.

*If you already chat with Claude and want to know the next step:* watch "Claude for Nonprofits: Moving Your Workflow Beyond Chat." Anthropic describes it as a live, hands-on session, and it is now listed as on demand. Its answer to what comes after chat is a set of three features: Projects, Skills and Connectors. The session demonstrates them on real nonprofit workflows.

*If you want to give Claude a task to carry out:* watch "Cowork for Nonprofits." Its subject is Claude Cowork, presented by Anthropic as Claude that a person can hand work off to and not only chat with. The pattern it describes starts with two moves by the user, who first states what is needed and then points Cowork at the source material.

The second and third webinars both move past chat, but by different routes. One covers Projects, Skills and Connectors, while the other covers handing work to Claude Cowork. Of the three, only the admin's guide is described as including a policy document.